A hardware startup demonstrates its irrigation-scheduling assistant at a trade show next week. The rehearsed run went perfectly, but colleagues are still editing the prompt daily, and the presenter has asked everyone to freeze their work.

No freeze is needed with Claude Managed Agents. A session, one stateful interaction with an agent, can be pinned to a known-good configuration by referencing the agent as `{type: "agent", id, version: N}`. If the rehearsal used version 14, the demo code in the Python SDK is:

```python
session = client.beta.sessions.create(
    agent={"type": "agent", "id": agent.id, "version": 14},
    environment_id=environment_id,
)
```

The demo stays reproducible whatever colleagues save. Leaving `version` out, or passing a plain string such as `agent="agent_abc123"`, resolves to whichever version is latest at the moment the session is created, which would pick up their unrehearsed edits.